A language tutor on Claude Pro shares a vocabulary artifact with students using "Anyone with the link." They report that the part that asks Claude for example sentences does nothing, and some see an almost empty page.

People who only have the link see less. Anyone opening it from outside the organization, or without signing in, sees the artifact, but parts that use Claude or connected apps don't work, and they can't see or add comments. On Pro, Max, and Ultra plans, "outside your organization" means anyone other than the owner, so every student counts.

The empty page comes from saved information. Outsiders can read what the artifact saves once they sign in to Claude, but can't change it. People who aren't signed in can't see it, so an artifact keeping most of its content there shows them little or nothing.